**If I drop down to a cheaper Claude model than Fable 5.2, do I lose room for long prompts or long replies?**

You keep the same token limits. Claude Fable 5.2, Claude Opus 5.6, Claude Sonnet 5.6, and Claude Haiku 5.5 all have a 1M-token context window and a 128K max output, which is the synchronous Messages API limit. Price does change from model to model. Base rates per million tokens are:

| Model | Input | Output |
| :---- | :---- | :---- |
| Claude Fable 5.2 | $8 | $40 |
| Claude Opus 5.6 | $4 | $20 |
| Claude Sonnet 5.6 | $2 | $10 |
| Claude Haiku 5.5 | from $0.10 | from $0.50 |

Claude Haiku 5.5's numbers are "from" prices, so read them as starting rates.